**`skill_id` path parameter of Delete Skill Version (Claude API)**

`skill_id` is the first path parameter of the Claude API's Delete Skill Version endpoint, which deletes one version of a skill. It is a string and serves as the unique identifier for the skill whose version is being deleted.

```
DELETE /v1/skills/{skill_id}/versions/{version}
```

One warning applies to this value: the format and length of these IDs may change over time, so neither should be treated as fixed.